**Giving Claude Desktop a port or a per-machine folder**

A tool that creates remote machines for Claude Desktop may need to report a port, or pick a different starting folder for each machine. Printing one JSON object, in place of a plain host line, covers both cases:

```json
{"sshHost": "dev@devbox-1234.example.com", "sshPort": 2222, "startDirectory": "~/project"}
```

The port is the optional `sshPort` field, written as a number. The folder is `startDirectory`, which takes the place of the folder configured in the `sshHostCommands` settings entry that ran the tool. Only `sshHost` has to be present.